**Tenant administrators in Claude for Government**

Tenant administrator access in Claude for Government is a membership held at the tenant level and managed on the **Admins** page. It is not one of the organization roles (User, Owner, Primary Owner). A tenant administrator is able to grant or remove the Primary Owner role and to change a Primary Owner's seat tier, with one exception: these abilities do not apply when the organization manages its own billing account.